**The `/build-zoom-meeting-app` skill in the Zoom plugin for Claude**

The GitHub repository anthropics/knowledge-work-plugins contains a partner-built Zoom plugin for Claude, which helps with planning, building and debugging Zoom integrations. The plugin offers slash workflows, each implemented as a skill under the plugin's `skills/` directory. One of them is `/build-zoom-meeting-app`, whose file declares its name and purpose in a short header:

```
---
name: build-zoom-meeting-app
description: Build or embed a Zoom meeting flow. Use when implementing Meeting SDK joins, web or mobile meeting embeds, meeting lifecycle flows, or when deciding between Meeting SDK and Video SDK.
---
```

The description names four occasions for the skill. Three are implementation jobs: joining meetings through Zoom's Meeting SDK, embedding meetings in a web or mobile app, and building meeting lifecycle flows. The fourth is a decision between two Zoom software development kits, the Meeting SDK and the Video SDK.

The skill's coverage falls into five areas. It handles Meeting SDK selection and platform routing. It helps plan the join and auth implementation. It covers the design of meeting creation together with the join flow. It weighs web against native platform considerations. Finally, it deals with decisions about the boundary between the Meeting SDK and the Video SDK.

On that last area the skill takes a definite position. Actual Zoom meetings belong on the Meeting SDK, and the skill lists "Using Video SDK for normal Zoom meeting embeds" first among its common mistakes. A developer who only wants an ordinary Zoom meeting to appear inside a web page or mobile app is therefore pointed toward the Meeting SDK.